An architect's building-materials advisor holds long conversations in which Claude reasons about each design. The developer wants that reasoning reused on later turns through prompt caching, where a `cache_control` field on a content block marks a cache breakpoint. A helper function stamps the field on every block of Claude's last reply, and the Claude API answers with a 400 error:

```text
messages.{i}.content.{j}.thinking.cache_control: Extra inputs are not permitted
```

Thinking blocks, which hold Claude's reasoning, don't accept a cache breakpoint. They don't need one of their own either. When `cache_control` sits on a block that comes later, the thinking ahead of it is cached along with that block.

The developer changes the helper to skip blocks whose `type` is `thinking` and to mark a block positioned after them.